**Q: Beyond audio, video and chat, what other helpers can I pull off `IZoomVideoSDK` in the Zoom Video SDK for Windows? I'm mainly after real-time media streams.**

For real-time media streams, call `getRealTimeMediaStreamsHelper()`. The method name is spelled out in full, while the return type is abbreviated to `IZoomVideoSDKRTMSHelper*`:

```cpp
virtual IZoomVideoSDKRTMSHelper* getRealTimeMediaStreamsHelper() = 0;
```

The Zoom plugin's Windows API reference in anthropics/knowledge-work-plugins also shows these getters on `IZoomVideoSDK`, the SDK's main interface: `getLiveStreamHelper()`, `getIncomingLiveStreamHelper()`, `getPhoneHelper()`, `getLiveTranscriptionHelper()`, `getCRCHelper()`, `getWhiteboardHelper()` and `getSubSessionHelper()`. Live streaming and incoming live streams are handled by two separate helpers, of types `IZoomVideoSDKLiveStreamHelper*` and `IZoomVideoSDKIncomingLiveStreamHelper*`. Each of the others returns a pointer to its matching type, such as `IZoomVideoSDKPhoneHelper*` or `IZoomVideoSDKWhiteboardHelper*`.